Anneke runs a small web agency. She is happy for Claude Code's sandboxed commands to read the `~/Sites/live` folder, but changes there should need a yes from her, with a reminder of why, and that yes shouldn't be saved for next week.

The object form of `sandbox.filesystem.ask` (Claude Code v2.1.354 or later) covers all three wishes. Each entry in this approval list is either a path string or an object with `path` and three optional fields:

- `access`: `"write"` blocks writes only.
- `reason`: text displayed in the permission prompt.
- `yesLasts`: `"session"` takes away the choice to save the approval for later sessions.

```json
{
  "sandbox": {
    "filesystem": {
      "ask": [
        { "path": "~/Sites/live", "access": "write", "reason": "These files are published", "yesLasts": "session" }
      ]
    }
  }
}
```

She puts this in her user settings, because Claude Code ignores `reason` in project and local settings.